# Worked example: reaching the limit of 5 gateways in Claude Tag

Priya, an organization Owner, has connected four gateways and one authorization server through Claude Tag's **Federated agent access** page. She tries to add a fifth gateway and reads: "This organization has reached its limit of 5 gateways. Remove one to connect another."

**Counting the addresses.** An organization can register 5 addresses. The authorization server's audience address, which is its **Issuer URL** value or its token endpoint, is also registered as a gateway. Four gateways plus that address make 5. Priya finds the extra row in the **Gateways** table, marked "Used by a connected authorization server. Manage it from the Authorization servers section."

**Option one: drop an unused gateway.** She clicks **Remove** in that gateway's row of the **Gateways** table, and a place opens up.

**Option two: drop the authorization server.** This takes two removals in a fixed order. First she clicks **Remove** in the server's row of the **Authorization servers** table. Then she removes its address from the **Gateways** table.

Priya chooses option one and connects the new gateway.

**A later request.** A colleague suggests registering a second authorization server whose token endpoint is the address of an existing gateway, hoping to avoid using another place. That won't work, since an address in an organization is either a gateway or a token endpoint and cannot serve as both.

Priya frees another place and retries quickly with the server's own address, and the **Connect an authorization server** dialog shows "Too many attempts in a short time." That is a general request limit, unrelated to the gateway connection check, which token endpoint registration never runs. She waits the stated time and tries again.